During code review, a security engineer spots a proxy token pasted in plain text into `gateway.yaml`, the config file of the team's Claude apps gateway. The token is sent as a fixed header to one upstream provider, and the author planned to swap it in with a script at deploy time.

Secret expansion replaces that script. Inside an upstream's `headers:` map, a value can reference an environment variable with `${VAR}` or a file with `${file:/path}`, and the gateway resolves it at boot:

```yaml
    headers:
      x-proxy-token: ${file:/secrets/proxy-token}
```

A file reference uses an absolute path and must be the field's entire value. With the variable form, such as `${PROXY_TOKEN}`, the gateway won't start if the variable is undefined or resolves to an empty value. Using `headers:` at all requires Claude Code v2.1.277 or later on each replica.